The Enterpret integration for Claude, which connects customer feedback unified in the Enterpret customer context graph, provides eight tools. Its Claude marketplace listing names them in this order:

```
get_organization_details
get_graph_schema
run_graph_query
search_graph_values
get_query_examples
search_graph_fields
find_user_quote
resolve_taxonomy_scope
```